The skill named brevo-api-and-webhook-planning ships in the Brevo Skills – Automations.app plugin for Claude. Its listing describes two alternative jobs: planning access to Brevo reporting, or reviewing how webhook data is handled. It carries out this work using approved account scopes, minimal fields and synthetic fixtures, meaning made-up test data.